The header `anthropic-beta: ce-plugins-2026-09-01` is optional on Get Plugin (`GET /v1/organizations/plugins/{plugin_id}`), an endpoint of the Claude API's Plugins API for Claude Enterprise organizations. The endpoint accepts the header but does not require it. Leaving it out creates a different obligation: the request must then send the `anthropic-version` header. This request omits the beta header and supplies the version:

```bash
curl https://api.anthropic.com/v1/organizations/plugins/$PLUGIN_ID \
    -H 'anthropic-version: 2026-10-21' \
    -H "Authorization: Bearer $ANTHROPIC_API_KEY"
```